For months a tenant-messaging platform has relied on one engineer signing in by hand to pull each message that Anthropic flags. The team now has a small collector service and wants it to authenticate without a person involved.

Workload Identity Federation is the fit on Claude Platform. It gives a workload the access token needed to read flagged messages through the Safety Cases API, a beta part of the Compliance API. A Safety Case is the record that lists those messages for the team to investigate.

An admin of the Claude Console organization creates a federation rule in the Claude Console with the `flagged_messages:read` scope and matches it to one exact workload identity, here the collector's. The service account on the rule must hold the admin role as well. The Python SDK then gets the token from the federation settings, and that token covers every workspace in the organization.